**Claude Tag setting: `instructions`**

`instructions` holds text that directs Claude in Claude Tag. The limit is 8,192 characters, counted after leading and trailing white space is trimmed. Null or blank text clears it. Instructions add up across settings levels such as a Slack workspace and a Slack channel: the text of each level that sets them is joined, broadest first. The Claude API's beta Set Up Slack Channel request takes the field in `settings`.

```json
{
  "slack": {"channel_id": "C0456EFGH", "workspace_id": "T0123ABCD"},
  "settings": {"instructions": "Keep answers short."}
}
```